A freelance copywriter keeps getting two kinds of AI drafts. Some are lively but ignore the client's brief; others follow every rule and read flat. He asks a colleague whether anyone building content tools has named this problem.

Alex Halliday, CEO of AirOps, a startup that helps marketing teams create content for AI search, described it in Anthropic's case study of his company. "There is always a healthy tension in great organic content," Halliday said. "It needs to be a balance between brand, performance, and information gain. Most models fail to strike that balance, either struggling with creativity or instruction adherence."

His three terms correspond to three requirements: content should reflect the brand's voice, perform well in search so it reaches its intended audience, and give readers genuine information gain. In Halliday's view, most models fall short on one side or the other.